**Q: Some of our batch jobs still run on Claude Sonnet 4.6, others on Claude Haiku 5.5. Is the extra-long output option reserved for the big Opus models?**

It isn't, and both of your models qualify. The option is the `output-300k-2026-03-24` beta header, which allows up to 300k output tokens on the Message Batches API. It works with these Claude models:

- **Opus:** Claude Opus 5.5, Claude Opus 5, Claude Opus 4.8, Claude Opus 4.7, and Claude Opus 4.6
- **Sonnet:** Claude Sonnet 5.5, Claude Sonnet 5, and Claude Sonnet 4.6
- **Haiku:** Claude Haiku 5.5

Keep in mind that this is a beta feature of the Message Batches API. The synchronous Messages API has its own output limit, which is 128K tokens on Claude Opus 5.5 and Claude Haiku 5.5.